`autoModeEnabled`, a managed configuration setting of Claude Desktop, gained a wider effect in v19.56994.1 (2026-12-22). From that release, setting it to `true` made new scheduled tasks start in Auto mode, and it did the same for projects with a main chat. The change was reported for the value `true`. This release entry also covered 19.56994.0, which some computers got first.